Ask first and then listen, or listen first and then ask? The developer of a fitness app faces that choice while scripting a request for an agent to review 500 training plans, watching it through to the final answer.

For Claude Managed Agents (beta), listen first. Progress arrives on the session's event stream, including the events of any workflow run, which is a background execution of a multi-agent program the agent writes. In the Python SDK, open the stream and send the `user.message` from inside it:

```python
with client.beta.sessions.events.stream(session_id) as stream:
    client.beta.sessions.events.send(
        session_id,
        events=[
            {
                "type": "user.message",
                "content": [
                    {"type": "text", "text": "Which plans in /plans skip a warm-up?"},
                ],
            },
        ],
    )
    for event in stream:
        print(event.type)
```

Replace the `print` with logic that tracks runs and stops once none is open and the session idles with `end_turn`.